A thinking block that appears in both a pre-summary request and a post-summary request gives a fixed point for comparing the turns that were kept. This alignment is used on captured Claude API requests involving on-demand compaction (beta `compact-2026-09-04`). It runs only where the `compaction` block occupies a separate `assistant` message; a block embedded at the start of the first kept message is valid for the API yet leaves those turns unchecked. The script doing this work is `prefix_diff.py`.